**SEP-2106 keeps schema validation mandatory**

SEP-2106, the Final Model Context Protocol (MCP) proposal created 2026-01-06, allows the full JSON Schema 2020-12 vocabulary in tool schemas but does not relax validation. Implementations MUST continue to validate all tool inputs and outputs against their declared schemas, `inputSchema` for arguments and `outputSchema` for results. JSON Schema validation already handles type checking, value constraints and required fields. The proposal gives separate security guidance for two areas that the wider vocabulary exposes: `$ref` dereferencing and the resource use of composition keywords.